**Policy level and architecture level: a contrast drawn by Salesforce's Meir Amiel**

One distinction runs through the interview with Meir Amiel that Anthropic published on December 18, 2026. Amiel, Salesforce's President and Chief Trust and Infrastructure Officer, repeatedly set policy against architecture, and late additions against early design.

**Timing.** Trust can be added after the fact or built in at the foundational layer, and Amiel argued for the second. More capable models, he said, raise the bar for the systems that surround them, so "security, privacy, and controls need to be built into the architecture from the beginning."

**Adoption.** Organizations can be given a secure, governed way to use AI from the start, or they can be left to improvise. Amiel expected them to use AI either way because they see its generational potential. "If we don't give customers a trusted path, they'll find their own," he said, and he warned that mistakes on that route can bring real security, privacy, and compliance risks.

**Collaboration.** Amiel said Salesforce was part of the private beta of Claude's Enterprise Frontier Safeguards, and that its work with Anthropic on security and privacy capabilities took place at the architecture level, not just the policy level. Anthropic's article noted that the product had reached public beta by publication.

**Evaluation.** A security leader can stop at policy or dig further. "Don't stop at the policy level," Amiel advised. The architectural questions he proposed concern who holds the keys, where data actually lives, whether an operator could enter a running system without the customer's knowledge, and what follows if the software itself fails or is compromised.